# Runbook audit: four recovery lines for MCP tunnels that need correcting

A platform team's runbook for Claude Enterprise MCP tunnels covers Docker Compose and Helm installs named `mcp-tunnel`. An audit flagged four lines. The corrections hold for research preview tunnels only on release 3.0.0 or later.

**Line 1: "Before rerunning setup, clear `data/` or the `mcp-tunnel` Secret."**
Remove this. Both can hold a certificate authority (CA) already on the tunnel, and setup keeps it. Keep the Secret on Helm and Argo CD, and keep `data/` on Docker Compose.

**Line 2: "If the first Helm install failed, delete everything and start over."**
Check `helm history mcp-tunnel -n mcp-tunnel` first. If it shows only a failed revision 1, run `helm uninstall mcp-tunnel -n mcp-tunnel`, which preserves the `mcp-tunnel` Secret, and install the chart again.

**Line 3: "If all of `data/` is lost, unpack the current backup and start."**
Two details are missing. The restored directory needs the same owner and mode, and the server certificate must be updated because the restored one can be expired. Both containers are created again after that.

**Line 4: "With no backup, make a `data` folder and start the stack."**
Replace it with this sequence:

1. Run `sudo install -d -m 0700 -o 65532 -g 65532 data` in the deployment directory.
2. Store the connect token again, without starting the stack.
3. Put the certificates back, by copying them or by running setup with a new token, as the host and certificate option require.
4. After setup passes or after the copy, create both containers again. Skip this if switching to a CA that setup added already did it.
5. If the connect token is new, have an Owner revoke the old token.